**CODEOWNERS and Claude Approvals**

CODEOWNERS works through GitHub: a branch rule can require a Code Owner's review of a pull request. Claude Approvals has its own way to name owners in its policy, the file in the repository that says who has to approve. To do that, use a people list in `seats` on the paths that those owners are responsible for.